# Authentication and Startup Failures in the Zoom MCP Connector

The Zoom plugin is a partner-built Claude plugin kept in the GitHub repository anthropics/knowledge-work-plugins. Its zoom-mcp skill contains a troubleshooting guide titled "Common Errors — Zoom MCP Server", which covers authentication, scope, search and retrieval, connection, and parameter and call-handling issues. The plugin bundles a connector to the Zoom MCP server, and several of the failures in the guide trace back to the access token held in the environment variable `ZOOM_MCP_ACCESS_TOKEN`.

Two authentication errors share the code `-32001`, so the message text is what tells them apart.

The first, `Access token is required`, appears when the bundled connector has no token available. In that state no Authorization header is sent to the Zoom MCP endpoint. The remedy is to set the variable and then restart Claude Code or re-enable the plugin:

```bash
export ZOOM_MCP_ACCESS_TOKEN="YOUR_ACCESS_TOKEN"
```

The second, `Invalid access token`, has three possible causes. The token expired, it was revoked, or it does not contain the exact MCP scopes needed for the tool that was called. A scope is a named permission that the token contains. Recovery takes four steps: refresh the token, update `ZOOM_MCP_ACCESS_TOKEN`, restart Claude Code, and verify the MCP-specific granular scopes.

A related symptom is that the Zoom MCP server does not appear in the client at all. The guide files this under connection issues and gives three checks. Confirm that the plugin is enabled, confirm that `ZOOM_MCP_ACCESS_TOKEN` is set, and restart Claude Code so that the bundled MCP server restarts.